**Can I summarize a long Claude conversation without making the user wait?**

*Our chat app freezes for a while whenever we compact the history. Is there a way to get the summary without stalling the next reply?*

Yes. Claude Platform calls this background compaction, and you will often hear it called async compaction. It is a beta feature of the Messages API. You request an on-demand compaction summary, which comes back as a compaction block, but you don't wait for it. The conversation carries on with its full history, and you swap the block in once it arrives. The pause you see comes from the ordinary compaction loop, which waits for the compaction response before going on. The background version takes that request off the conversation's path.